**Our eval review always ends up being only about the grader. What else should a health audit of a Claude eval cover?**

The grader is one area of five. Each has its own question:

- **Task design:** are the cases right?
- **Harness design:** is the scaffolding right?
- **Metrics hygiene:** are cost and latency measured correctly?
- **Grader design:** is the scoring right?
- **Detecting the change you're after:** is there enough signal for the decision you need to make?

A review limited to scoring leaves four of these questions unasked. Your grader could be flawless while the cases are poor, the latency figures are measured wrongly, or the eval has too little signal to separate the two Claude configurations you're comparing.